If an Observation lacks both its `status` and its `code`, the two problems can be reported in one FHIR error response. The `fhir-developer` skill in Anthropic's Claude for Healthcare plugin gives each problem its own entry and identifies the element at fault through `expression`:

```json
{"severity": "error", "code": "required", "diagnostics": "Observation.status is required", "expression": ["Observation.status"]}
```

A second entry follows the same shape with `"expression": ["Observation.code"]`. The skill's resource examples reference places both in the `issue` array of a single OperationOutcome.